**Three topics of the "Scheduled tasks" webinar compared**

Anthropic and its partner Andela scheduled the webinar "Scheduled tasks: hand Claude the work you repeat every week" for Dec 22, 2026. Scheduled tasks have Claude run recurring work on a schedule. Three of the agenda's topics each come with a counted set of material, compared below.

| Agenda topic | What it offers | Detail given on Anthropic's event page |
|---|---|---|
| What's worth scheduling | Four quick questions | They sort work to hand off from work to keep in a chat |
| How to write a task that runs well without you | Five habits | Three are named: asking for drafts, reporting on quiet days, keeping track of what's done |
| What it looks like on real work | Three live demos | A weekly digest, an inbox watch, a morning brief |

The topics serve different purposes. The four questions address a choice, namely whether a job should become a scheduled task or stay in a conversation with Claude. The five habits address writing, and their aim is a task that performs well when the user is absent. Anthropic's page names only three of the five.

The demos show the feature in use. The inbox watch flags urgent requests, the morning brief learns from the user's replies, and the weekly digest completes the set. Anthropic states that all demo data is fictional.